Dana runs a small dental practice, and patient messages pile up in GoHighLevel through the day. She would like to read a thread, answer it and line up tomorrow's texts without leaving her chat with Claude.

Conversations & SMS for GoHighLevel, a MakeBox plugin listed on the Claude marketplace, is built for this. It opens any GoHighLevel conversation inside the chat. From there Dana can ask for a summary of the whole thread, answer by SMS, email or another channel, and leave a comment for her team. The plugin also lets her use saved templates, schedule messages and export a period of messages. She starts from the plugin's marketplace page, where the "Add to Claude" link adds it.